Sofia builds a trip-research assistant in which Claude uses tools that run on the server side, several rounds within one request. She would like to watch tokens pile up round by round and to show how large the conversation has grown.

In the Claude beta Messages API, `usage.iterations` lists token usage per sampling iteration, and the entries whose `type` is `message` are the ones she needs. They represent model sampling iterations, such as the turns of a server-side tool use loop. They serve two purposes: reading them in turn shows how tokens accumulate across the loop, and the last `message` entry is the basis for calculating the context window size.

```python
turns = [e for e in usage["iterations"] or [] if e["type"] == "message"]
for t in turns:
    print(t["input_tokens"], t["output_tokens"])
last = turns[-1] if turns else None
```